**When `reloadPlugins()` rejects with `addPlugins`**

A rejected `reloadPlugins()` call in the TypeScript Agent SDK adds none of the plugin folders listed in its `addPlugins` option, so a retry has to list them in `addPlugins` again. For three causes of rejection, the session holds on to the plugins it had before the call: a relative `path` or malformed entry, the `disableSideloadFlags` managed setting turned on by an administrator, and a sandbox configuration that couldn't be rebuilt. `addPlugins` needs Agent SDK v0.3.301 or later and Claude Code v2.1.301 or later.